Grace is writing the route on her nonprofit's server that will take incoming event notifications, and she is also cataloguing every API path her TypeScript code calls. She wants to know which SDK methods accept the notification's body and which paths to record for them.

The Anthropic TypeScript SDK has a beta Webhooks resource with two methods, `client.beta.webhooks.parseUnverified(body)` and `client.beta.webhooks.unwrap(body)`. Each takes a `body` argument.

```ts
client.beta.webhooks.parseUnverified(body);
client.beta.webhooks.unwrap(body);
```

Both methods are listed with the return type `void`, and neither is paired with an HTTP endpoint. That sets them apart from a method like `client.beta.files.list({ ...params })`, which maps to GET /v1/files. Grace therefore has no path to enter in her catalogue for either webhook method.